**Storage housekeeping for the memory tool**

Storage for Claude's memory tool lives in your infrastructure, and since your application runs every file operation Claude requests through the Claude API, keeping that storage in check is your responsibility. Three practices apply:

- Track the size of memory files.
- Cap how large a file can grow.
- Periodically delete memory files that have not been accessed in a long time.

The first two address file storage size, and the third is memory expiration.